**Add Session Resource on Google Cloud (Anthropic managed)**

On Google Cloud (Anthropic managed), the beta Add Session Resource endpoint adds an uploaded file to a Managed Agents session through `claude.googleapis.com`. The project and the workspace ID are both part of the URL path, and the bearer token comes from a `gcloud` command:

```bash
curl https://claude.googleapis.com/v1/projects/$ANTHROPIC_GOOGLE_CLOUD_PROJECT/locations/global/workspaces/$ANTHROPIC_GOOGLE_CLOUD_WORKSPACE_ID/invoke/v1/sessions/$SESSION_ID/resources \
    -H 'Content-Type: application/json' \
    -H 'anthropic-version: 2026-10-21' \
    -H 'anthropic-beta: managed-agents-2026-04-01' \
    -H "Authorization: Bearer $(gcloud auth application-default print-access-token)" \
    -d '{
          "file_id": "file_011CNha8iCJcU1wXNR6q4V8w",
          "type": "file",
          "mount_path": "/uploads/receipt.pdf"
        }'
```

The version header, beta header and body are identical to those in the api.anthropic.com example.